**Anything: a coding agent for people who do not code**

Anything is a software startup based in North America. Its product is an AI agent, powered by Claude and the Claude Agent SDK, that lets non-technical people turn an idea into working software without writing code. The Agent SDK is a collection of tools that helps developers build agents on top of Claude Code. Anthropic's customer case study, "Anything builds coding agent for 1.5 million users with Claude Agent SDK," counted 1.5 million users on the platform.

Scope separates the agent from simpler code-generation tools. It does not hand back isolated snippets; it carries a product-building workflow from start to finish, including databases, backend logic, mobile deployment, App Store submission and payments.

The non-technical audience raised the bar for the agent. Producing code was not enough: the agent had to handle complex workflows reliably, fix its own errors over long building sessions and hold its quality throughout. Co-founder Marcus Lowe said the route from simple tools to complex product creation became clear "once AI models reached the level of reliable instruction following, parallel tool-calling, and consistent tool reliability."

Anything's architecture lets the agent see the user's whole stack, including runtime behavior as well as the codebase. That design requires a model with strong tool calling, reliable reasoning across many steps and consistent coding quality.

Several user projects in the case study show the range. Someone with no engineering background built The Collective, a social app for making friends and meeting people in the Philadelphia area. Laurent, a French film director, launched Telefan, a streaming app with voice-driven discovery that helps people find thousands of hard-to-find French TV films. A third user was creating an AI radio station where listeners generate music through the ElevenLabs API and earn royalties when their tracks are played.